Priya runs tooling for a game studio whose Claude Tag sessions work in an Anthropic-hosted environment. She wants to shut off requests to a few hosts, and she wonders whether the same kind of rule would also stop pushes to GitHub. The call she needs is Create Bundle Domain, a beta endpoint of the Claude API:

```
POST /v1/organizations/claude_tag/bundles/{bundle_id}/domains
```

It adds a Bundle Domain, a rule that allows or blocks requests in the sessions that can use the Bundle named by `bundle_id`. Her second question has a definite answer. In an Anthropic-hosted environment, the rule does not apply to Claude's fetch tool, and it does not apply to API requests and Git operations on GitHub. A block that Priya creates this way therefore leaves Git pushes to GitHub and the fetch tool unaffected in her environment.